# Workspace scope in the Message Batches API

With the Message Batches API, every batch belongs to a Workspace in the Claude Console. A batch here is a set of Messages requests submitted for asynchronous processing. The Workspace your request runs in determines what is visible: all batches created within that Workspace can be viewed, along with their results.